# Troubleshooting: a manually built MCP App's UI is missing or unstyled

This entry applies to a TypeScript MCP App, an interactive UI served by a Model Context Protocol server, set up by hand with Vite and Express.

**Check whether the CSS and JavaScript are allowed in the iframe.** The UI resource is rendered in a secure iframe with a deny-by-default Content Security Policy (CSP). An app that has CSS and JS assets needs one of two remedies: configure CSP, or bundle the assets into the HTML with a tool like `vite-plugin-singlefile`.

**Check whether the bundled file exists.** The handler given to `registerAppResource` (from `@modelcontextprotocol/ext-apps/server`) answers the host's request for the UI by reading the built file in `dist` as utf-8:

```typescript
const html = await fs.readFile(
  path.join(import.meta.dirname, "dist", "mcp-app.html"),
  "utf-8",
);
```

Run the build before serving, from inside the app folder, with `npm run build && npm run serve` on macOS or Linux.

**Check what the handler returns.** The HTML goes in a `contents` array together with the app's `ui://` URI and the `RESOURCE_MIME_TYPE` constant:

```typescript
return {
  contents: [{ uri: resourceUri, mimeType: RESOURCE_MIME_TYPE, text: html }],
};
```

**Check whether the tool points to the resource.** Serving the HTML is only one of the server's two duties. The other is registering a tool that includes `_meta.ui.resourceUri`.

**Check the scripts.** `package.json` should enable ES module syntax and define both commands, with `tsx` running the TypeScript server:

```json
{
  "type": "module",
  "scripts": {
    "build": "vite build",
    "serve": "npx tsx server.ts"
  }
}
```